**Q: If I connect Reply.io MCP for Claude, it sees the same Reply data I can see, right?**

That's right. Reply.io MCP for Claude, the marketplace plugin that links a Reply.io account to Claude, has you sign in with your own Reply account. Once you have signed in, Claude works with the same data that you already have access to. The plugin's listing puts it this way: "Sign in with your Reply account, and Claude works with the same data you already have access to." So the contacts, sequences and inbox threads Claude handles for you are the ones available under your Reply login.